Building a physics glossary, Hannah worries about words with several senses. She is about to write a lookup table that tags each meaning of "quantum" before her server sends text to `claude-haiku-4-5` through the Anthropic API.

Two stages of Claude's own processing deal with this ambiguity. In the embedding stage, each token (a chunk of input text) is converted into an embedding, a long list of numbers representing all possible meanings of that word. For "quantum", these include a discrete unit of physical quantity, quantum mechanics concepts, something extremely small, and quantum computing applications.

In the contextualization stage, Claude refines each embedding based on the surrounding words to determine the most likely meaning, adjusting the numbers to highlight the appropriate definition. Hannah can send the word inside its sentence, as in "What is quantum computing?", where the neighbouring words supply that context.